File, function, case ID and transcript line are the four kinds of pointer that serve as evidence in an eval audit finding. Each tells the author of a Claude API eval where to look. A finding such as "Case 14's expected answer looks stale - the library changed its default in v3" uses a case ID and can be acted on. The remark "some labels may be stale" carries no pointer and leaves the author with nothing to act on.